**Q: The only workspace that used my `anthropic_external_key` is archived now. Can Terraform delete the key? If not, how do I get it out of my config?**

It can't. With the Anthropic Terraform provider, `terraform destroy` deletes the key configuration only while no workspace uses the key, and archived workspaces count. Attaching a key to a workspace is one-way, so detaching it first isn't an option.

What you can do is have Terraform stop managing the key. Use a `removed` block for the `anthropic_external_key` resource, and give that block this setting:

```hcl
lifecycle { destroy = false }
```

Terraform then stops managing the key without trying to destroy it.